**Q: My MCP client now holds an ID-JAG from our identity provider. I assume the next step is sending the user's browser to the MCP Authorization Server's authorization page to approve access?**

Skip that redirect. Under MCP Enterprise-Managed Authorization, the client must not send the user to the MCP Authorization Server's authorization endpoint. Instead, it calls that server's token endpoint and exchanges the ID-JAG (Identity Assertion JWT Authorization Grant) for an access token, using this grant:

```
urn:ietf:params:oauth:grant-type:jwt-bearer
```

The enterprise identity provider already evaluated policy before issuing the ID-JAG. The MCP Authorization Server validates the ID-JAG and returns an MCP access token, which the client uses when calling the MCP API.